**Q: I'm new to this plugin and we haven't connected any of our systems yet. I heard you can still write a nonconformance report with Claude for Manufacturing using only what the inspector gives you. Is that true?**

That is right. The `ncr-writeup` skill in Claude for Manufacturing runs on a pasted finding and an uploaded drawing, with no connector at all. If there is no inspection export either, the skill works from the finding as it was described, and the measurements in the nonconformance report (NCR) are whatever the inspector reports. Other missing inputs have their own fallbacks: without the ERP, for instance, the skill asks about shipments and records in-transit and at-customer parts as unverified until someone confirms them.